**Q: We're on Claude Enterprise. Is there a way to control which of our people can open a ticket with an actual person at Anthropic?**

Yes. The Support contacts setting on the Claude Enterprise plan lets your organization choose which members can open tickets with Anthropic's human support team. The people you designate are called support contacts. Anyone who isn't configured as a support contact still has somewhere to turn: those users get help from AI support, which can answer many common questions instantly. A Primary Owner or an Owner configures the setting in organization settings by selecting the groups whose members should receive human support.